The IDC Business Value Solution Brief for Claude Code, an Anthropic-sponsored study of four U.S. organizations, described what changed in the software delivery process with Claude Code. IDC reported faster feature development and an increase in releases per application per year. It also reported that onboarding to legacy or unfamiliar code became faster, with fewer escalations.